**Q: My subagent's frontmatter has `autoCompactWindow` well above 100000, so it should be valid, but Claude Code behaves exactly as before. What am I missing?**

Meeting the `100000` minimum isn't enough on its own. Two causes are worth checking.

First, the value has to be below the auto-compact window the subagent would otherwise inherit. The field exists to make a subagent compact earlier, so a number at or above the inherited window produces no change. Lower it below that window.

Second, look at how you launch the agent. If the entire session runs as this subagent, through the `--agent` flag or the `agent` setting, `autoCompactWindow` has no effect. In that case, set the session's own auto-compact window instead.

The field needs Claude Code v2.1.296 or later.